**So, long story: our agent hands tasks to subagents, there's a queue worker too, and somebody once wrote a custom retry wrapper. Claude fallback is set up, but refusals still show up. Where do I start digging?**

All three components you named are suspects. A retry handler, a background worker, or a subagent can send a Claude API request without fallback, the mechanism that retries a refused request on another model. Check how each of them sends its requests. If you use the client-side middleware, note that it handles only calls to the beta Messages methods.

Look at the response as well, because a skipped fallback is listed last among the likely causes. The most common is that every model declined, in which case `model` names the last one.